At a veterinary clinic, the front-desk chatbot runs on the Claude API and can call two functions. One is described as "Gets pet records" and the other as "Gets pet visit information." When an owner asks when the dog is due back, Claude fetches the medical file, though the developer wanted the appointment calendar.

In Claude API tool use, a call to one tool when another was intended most likely comes from ambiguous descriptions. The fix is to sharpen them so that they separate the tools by when to use each one, not only by what each one does. The clinic's two descriptions could become:

```text
Gets a pet's medical file. Use when the question is about past diagnoses, vaccines or treatments.

Gets a pet's appointments. Use when the question is about upcoming or scheduled visits.
```